**Managed settings and Claude Code plugin policy**

Managed settings are the policy file or server-delivered policy that every machine in an organization reads when it runs Claude Code. For plugins, they give an administrator control over which plugins Claude Code installs and which it allows, across all of those machines. Placement matters, because most organization-level plugin controls in Claude Code work only when they are set in managed settings. These controls govern Claude Code itself. Deciding which plugins members can use in claude.ai and Cowork is a separate administrative task.